Investigating potential misuse of Claude on Amazon Bedrock, or simply understanding how it is being used, is the reason to keep logs. Thirty days, on a rolling basis, is the minimum window that Anthropic advises. The figure is a recommendation and a lower bound. On Bedrock, prompts and completions can be captured for this activity logging with the invocation logging service.